Teammates who open a Claude Science chat that you shared see a view-only copy, which covers the conversation up to the point of sharing. If they continue the chat, a copy of its messages and files stays with them. When the conversation has moved on and you want them to see the newer messages, click **Share** in the chat, followed by **Update**.